**Q: My app built on the Zoom Video SDK for Web is mostly used to show video clips with sound. I assumed `startShareScreen` only takes the canvas and has no settings for that. Am I right?**

No, it also accepts an options object as its second argument. The Zoom plugin's screen-share guide shows three options. `displaySurface` takes `'monitor'`, `'window'` or `'browser'`. Setting `audio: true` shares system or tab audio along with the picture. Setting `optimizedForSharedVideo: true` optimizes the share for video content. For clips with sound, the last two are the relevant ones:

```javascript
await stream.startShareScreen(shareCanvas, {
  displaySurface: 'monitor',  // 'monitor' | 'window' | 'browser'
  audio: true,                // Share system/tab audio
  optimizedForSharedVideo: true,  // Optimize for video content
});
```

Here `stream` comes from `client.getMediaStream()` and `shareCanvas` is the element that renders your share preview.